**Q: Did TAMKO try Claude with a small group before giving it to the whole company? I assume a manufacturer wouldn't roll it out blind.**

Yes. TAMKO Building Products, the shingle maker, first gave Claude to a test group of ten people. CEO David Humphreys said in Anthropic's customer story that this happened late in the year before the interview, and that within weeks the ten had moved nearly all of their daily work to Claude. TAMKO then rolled Claude out company-wide in January. According to the story, active Claude users grew from 26 to 503 since that January, which is more than half the company. Humphreys said some people on the plant floor were nervous at first, and added, "I've never had so little resistance to a new thing in my life."